**Did anyone from Anthropic talk at Code with Claude about how their own engineering teams changed once AI was writing so much of the code?**

Yes. Fiona Fung, Leader for Engineering and Product for Claude Code and Cowork, gave a Code with Claude session on running an AI-native engineering org, and a recording of it is available. In the talk she walks through how the bottlenecks changed at Anthropic, and three areas are named: review, ownership and hiring. She also covers the norms that Anthropic rewrote in order to keep shipping. The talk draws on Anthropic's own experience as an engineering organization.